One `content_block_start` event, then a series of `input_json_delta` events: a developer who has streamed calls to their own tools from the Claude API already knows this pattern from client `tool_use` blocks. The same pattern, in the same server-sent events (SSE) stream, describes a call that Claude makes directly to a tool Anthropic runs, such as web fetch. The block that records such a call has the type `server_tool_use`, and its `id` starts with `srvtoolu_`, which separates it from a client tool call.